**Two gaps that remain after zipping a marketplace**

Packaging a plugin marketplace as a `.zip` solves access to the directory itself, but two kinds of externally sourced plugin stay beyond a full check in the Claude Enterprise Plugins API. First, private GitHub sources outside the repository are reported as not found, since they are requested anonymously. Second, sources on non-GitHub hosts are skipped by validation altogether and wait for the actual synchronization to be examined; `marketplace_validate_source_not_checked` is the warning such plugins normally carry. Both gaps apply to `validate_archive` just as they do to `validate_repository`.